**How to configure the Foundry, AWS and Google Cloud Ruby clients with arguments or environment variables**

Three platform clients ship inside the main `anthropic` gem, and each accepts certain settings in two ways: as constructor arguments or as environment variables.

**Step 1. Install the companion gem.** `Anthropic::AWSClient`, the beta client for Claude Platform on AWS, requires `aws-sdk-core`. `Anthropic::GoogleCloudClient`, the beta client for Claude Models on Google Cloud (Anthropic managed), needs `googleauth`.

**Step 2. Give the AWS or Google Cloud client its workspace ID.** Both constructors take `workspace_id:`, but each client reads its own variable.

```ruby
aws = Anthropic::AWSClient.new(workspace_id: aws_workspace_id)
google = Anthropic::GoogleCloudClient.new(workspace_id: google_workspace_id)
```

To keep the ID out of the code, set `ANTHROPIC_AWS_WORKSPACE_ID` for Claude Platform on AWS, or `ANTHROPIC_GOOGLE_CLOUD_WORKSPACE_ID` for the Anthropic managed Google Cloud offering.

**Step 3. Give the Microsoft Foundry client a resource and a credential.** `Anthropic::FoundryClient` takes `resource:` together with `api_key:`.

```ruby
foundry = Anthropic::FoundryClient.new(
  resource: foundry_resource,
  api_key: foundry_key
)
```

An application that authenticates with Microsoft Entra ID passes `azure_ad_token_provider:` in place of `api_key:`. The environment route for Foundry uses a pair of variables, `ANTHROPIC_FOUNDRY_RESOURCE` and `ANTHROPIC_FOUNDRY_API_KEY`.

| Ruby client | Constructor arguments | Environment variables |
|---|---|---|
| `Anthropic::AWSClient` (beta) | `workspace_id:` | `ANTHROPIC_AWS_WORKSPACE_ID` |
| `Anthropic::GoogleCloudClient` (beta) | `workspace_id:` | `ANTHROPIC_GOOGLE_CLOUD_WORKSPACE_ID` |
| `Anthropic::FoundryClient` | `resource:` and `api_key:` (or `azure_ad_token_provider:`) | `ANTHROPIC_FOUNDRY_RESOURCE`, `ANTHROPIC_FOUNDRY_API_KEY` |